Planning work around the room still free in the context window is a capability limited to two Claude models. One is Claude Haiku 4.5. The other, Claude Sonnet 4.5, is retired on Anthropic-operated platforms, though partner-operated platforms decide their own retirement timing. Each follows its remaining space, or "token budget," as a conversation grows and fits tasks to it. Anthropic calls this context awareness, and combining it with the memory tool works well when an agent has to cross from one context window into the next.